When a developer uploads a Skill to the Claude API and then runs it from a Messages request, the Skill's definition and its execution data are both retained. Anthropic's standard data retention policy is what applies to them. Having a Zero Data Retention arrangement, abbreviated ZDR, doesn't alter this, because Agent Skills are not covered by ZDR arrangements.